**How can I see which workspaces are attached to one of our telemetry destinations?**

*We set up a telemetry destination for our organization a while back, and nobody remembers which workspaces we put on it. Is there an API call for that?*

Yes. The Claude API has an endpoint named List Telemetry Destination Workspaces, which belongs to the beta organization endpoints. Send a GET request with the destination's ID in the path:

```
GET /v1/organizations/telemetry_destinations/{destination_id}/workspaces
```

The response lists the workspaces on that destination's workspace list, with the newest entry first. One exception matters: a destination whose `workspaces.type` is `all` has no list, so the page that comes back for it is empty.